# From Spreadsheets to a Sector-Wide Tool: The Stages of Grant Guardian

The Claude Enterprise case study on the Patrick J. McGovern Foundation (PJMF) traces how the foundation came to build Grant Guardian, its tool for financial due diligence (reviewing a nonprofit's finances ahead of a grant). The stages are listed in order.

**Stage 1: The Excel process.** PJMF trained staff to extract specific financial metrics in an Excel-based process. Edge cases came up frequently, and each required an individual judgment call. Nick Cain, Vice President of Strategy & Innovation, recalled: "People would add comments saying they pulled in a number but noticed the date cutoff was different, so they did some back-of-the-envelope math to adjust it." He considered the adjustment reasonable but noted that the next reviewer wouldn't necessarily decide the same way.

**Stage 2: The decision to build.** Having met these problems firsthand, PJMF recognized that the process wasted time for funders and applicants both. It was one of only a few private foundations with its own engineers and data scientists, and it chose to build a solution for the whole philanthropic sector.

**Stage 3: Choosing a model.** The foundation evaluated multiple AI models and picked Claude. Its values aligned with Anthropic's, and Claude's approach to data privacy carried particular weight because the tool would process nonprofits' confidential financial documents and grant applications.

**Stage 4: Use after launch.** By the time of the case study, hundreds of grants had been processed since Grant Guardian's launch. More than 100 philanthropies across the United States were using it, with United Way affiliates among the grant makers.